The [claude.ai-only] tag in the Office agents span schema marks attributes that are populated only when the user signs in with a Claude account. On Amazon Bedrock, Google Vertex AI and gateway deployments they are absent. The `file.upload` span and every `mcp.*` attribute fall under this tag, because file upload and MCP server connections are Claude platform features. An absent attribute is left off the span entirely, so your custom OpenTelemetry collector never sees the key with a null value.